**What a Vendor Application Link Does**

Some companies reach Claude through a software vendor's product, such as a coding assistant or a customer support tool. Such a company can apply to Anthropic for zero data retention or Enterprise Frontier Safeguards (EFS) on the requests that it sends through that product. The route exists for companies whose vendor asked them to apply. A company with no such request from a vendor uses the standard Enterprise Frontier Safeguards application.

The process starts with a link from the vendor. That link opens the Verification Portal, which is Anthropic's site for applying to programs. Inside the portal, the vendor is called a "platform" or "partner". The application is meant for established organizations that Anthropic can verify from public records. Anthropic reviews each application, and the review can take several weeks.

Approval can bring two things to requests sent through the vendor. The first is a data retention exemption. Covered Models are the models that require data retention, and under the exemption they run under the vendor's Legacy zero data retention (Legacy ZDR). The second is EFS, which applies to the requests if the vendor supports it.

EFS is in beta. It is available under the customer's agreement with Anthropic, such as the Internal use only terms, the Commercial Terms of Service, and the Service Specific Terms.

A company that Anthropic has already approved does not apply again. It links its organization and then moves on to finishing setup.